The Wiz connector for the Claude Compliance API lets organizations discover AI projects, models, and users. While doing so, it identifies security risks, with elevated roles and sensitive data within knowledge bases as two examples. The connector is one of many integrations that security and compliance platforms have built on the Compliance API, which is available to Claude Enterprise plans and Claude Platform customers.